Consider an agent in Claude Managed Agents (beta) that takes guidance from an advisor model and has never had subagents. Its owner moves it to `multiagent_20261001` (not offered on Amazon Bedrock) and wants it to go on without delegating. Switching off `subagents.inline_agents` alone while listing no agents gets a 400 error. The working approach disables the parent setting, `subagents`:

```json
"subagents": { "type": "disabled" }
```